Desktop extensions are installable packages for Claude Desktop, comparable to browser extensions, and each one is a local MCP server. With one click they connect Claude to local files, calendars, emails, and messaging apps. A curated directory inside the app lists verified extensions, among them filesystem access and iMessage. For security, extensions use code signing, encrypted storage for sensitive data like API keys, and enterprise policy controls. To browse them, go to Settings > Desktop app and select "Manage" next to Extensions, or open Settings > Extensions in the older Settings layout.